**Recording renamed and removed plugins in a Claude Code marketplace**

When a maintainer changes a plugin's `name` in a Claude Code marketplace, or drops the plugin altogether, `marketplace.json` has a place to record what became of the old name. It's a map that points the earlier name to the present one, or to `null` if the plugin was removed. The map goes at the top level of the file under the key `renames`. Here a plugin once named `fmt` is now `formatter`:

```json
"renames": { "fmt": "formatter" }
```